A change to only the port, path or query of an Inference hooks endpoint is invisible in `webhook_url`, which shows just the scheme and host, such as `https://hooks.example.com`. To detect such an edit in the Claude Compliance API feed (`GET /v1/compliance/activities`), check `webhook_url_changed` on the same `inference_hooks_config_updated` activity; it covers any part of the address. Activities from before the field was set on every save have it null or absent. So does the record from turning Inference hooks on, since that record changes no address.